At a small ticketing company, a backend programmer needs an endpoint that receives notifications from Mercado Pago. She wants incoming messages validated before her system acts on them, and she wants a way to investigate when something goes wrong with delivery.

The Mercado Pago plugin for Claude Code includes a skill for this, called `mp-webhooks`. A webhook is a notification that one service sends to another service's endpoint, and the receiver is the code that accepts it. The skill provides two things. The first is a receiver scaffold, meaning starter code for that endpoint, which is HMAC-validated; HMAC is a keyed signature method for checking that a message is authentic. The second is diagnostics for webhooks. In the plugin, one agent routes to `mp-webhooks` and three other skills.